`getCallHistory`, a JavaScript function in the Zoom plugin's Phone API Service Pattern example from Anthropic's knowledge-work-plugins repository, normalizes v2/v3-style Zoom Phone payloads for downstream code. After parsing the response into `data`, it picks its rows in a fixed order: `call_history` first, `call_logs` as the fallback, and an empty array if neither field supplies a value.

```javascript
const data = await res.json();

// Normalize v2/v3 style for downstream code.
return (data.call_history || data.call_logs || []).map((row) => ({
  callHistoryUuid: row.call_history_uuid || row.id,
  callId: row.call_id,
  raw: row,
}));
```